Candid is a plugin listed in the Claude marketplace, at claude.com/marketplace/plugins/candid. Its one-line description reads "Research nonprofits and funders using Candid's data." The plugin takes its name from Candid, whose data on nonprofit organizations and funders it draws on, and the listing page carries an "Add to Claude" link for adding it.